Builds of a landscaping company's quote-writing plugin never go live. The pipeline insists on a clean `pass`, and these versions report no scan result at all.

The gate is too strict. In a Plugins API release pipeline for Claude Enterprise, a version can move on to pinning or promotion in two cases: `content_scan` is `null`, so there is no scan to check, or it is `completed` with `pass` or `warn`. Any other result means that the new build is not promoted in that run. The pipeline keeps the held build's version ID for follow-up and still continues to the step that sets the served version. There it sends `POST /v1/organizations/plugins/{plugin_id}` with `served_version_id` set to the version it wants served, even if that one is already served.